A detailed, cited analysis of an article that the user never linked is the end product of four steps on the Claude API. The analysis rests on full content that `web_fetch` retrieved. That content came from results Claude selected as the most promising, and those results came from a `web_search` for relevant articles on the topic, such as quantum computing. A model such as `claude-opus-5-6` follows this order (search, select, fetch, analyze) when the request enables both tools and web fetch has citations on. The workflow is called combined search and fetch.